# Worked example: a user profile on Google Cloud (Anthropic managed)

A company reaches Claude through Google Cloud (Anthropic managed) and wants to register a customer whose row in its database has the key `user_12345`. The tool for this is Create User Profile, one of the Claude API's beta endpoints: it registers one end customer and hands back the ID to send on later requests made for that customer.

Two parts of the call are specific to Google Cloud. The path `/v1/user_profiles` is appended to a project-scoped prefix on `claude.googleapis.com` that ends in `locations/global/claudeOrganization/invoke`. The bearer credential is a Google access token printed by the `gcloud` command-line tool, so no Anthropic API key appears in the command.

```bash
curl https://claude.googleapis.com/v1/projects/$ANTHROPIC_GOOGLE_CLOUD_PROJECT/locations/global/claudeOrganization/invoke/v1/user_profiles \
    -H 'Content-Type: application/json' \
    -H 'anthropic-version: 2026-10-21' \
    -H "Authorization: Bearer $(gcloud auth application-default print-access-token)" \
    -d '{
          "external_user_details": {
            "account_status": "active",
            "country": "US",
            "entity_type": "business",
            "onboarded_at": "2024-11-02T08:15:00Z",
            "reference_id": "user_12345"
          },
          "metadata": {},
          "name": "Example User"
        }'
```

The JSON body and the `anthropic-version: 2026-10-21` header match a call to the direct Claude API. The database key goes in `reference_id`, the platform's own reference for the entity, nested under `external_user_details` next to the status, country, entity type and onboarding time. The remaining two fields, `metadata` and `name`, are outside that object.

Two values have format rules. `country` is an ISO 3166-1 alpha-2 code in upper case for the entity's country and not the platform's. `onboarded_at` is a complete RFC 3339 timestamp no more than 1 minute in the future.